`thinking: {"type": "between_tools"}` is the Messages API setting for Claude Sonnet 5.5 (`claude-sonnet-5-5`) that turns off up-front thinking, which is the thinking that comes ahead of the response. Without any `thinking` parameter, this model uses adaptive thinking. Two rules apply: send the setting at `high` effort or below, and put no other field in the `thinking` object.

```json
{
  "model": "claude-sonnet-5-5",
  "thinking": {"type": "between_tools"},
  "output_config": {"effort": "high"}
}
```